**What goes in `errors.jsonl`**

Entries in `errors.jsonl` describe a round's infrastructure health: retries, timeouts and served-model mismatches. The file matters when judging results from the `/claude-api hillclimb` loop, which changes a Claude-powered app and re-runs a fixed eval each round. When a round's error profile differs grossly from the baseline's, its score is not a comparable data point. Such a round is voided and rerun.